The Create RBAC Group endpoint of the Claude API, in beta and available to Claude Enterprise organizations only, can be called with curl. The request authenticates with a Bearer token in the `Authorization` header and carries a JSON body containing `name`. This command creates a group called Engineering:

```bash
curl https://api.anthropic.com/v1/organizations/rbac_groups \
    -H 'Content-Type: application/json' \
    -H 'anthropic-version: 2026-10-21' \
    -H "Authorization: Bearer $ANTHROPIC_API_KEY" \
    -d '{
          "name": "Engineering"
        }'
```